**How do I tell whether my retry after a Claude refusal earned a credit?**

*A teammate told me that Claude Platform can credit something when a refused request is resent to a second model. I've never used it. How does it work, and where do I check the result?*

The feature is fallback credit redemption, and it is in beta under the header value `fallback-credit-2026-07-01`. When Claude refuses a request, the response can include a token in `stop_details.fallback_credit_token`. You then retry on a fallback model and pass the token in the `fallback_credit_token` field, which redeems it. The result appears in the `usage.fallback_credit` object.

Some refusals have no token, so check for `null` first. A fallback beta is needed on both the request that might be refused and the retry.